When an engineer asks "which design should we pick" or "how sensitive is this decision to the weighting," the Claude for Manufacturing plugin has a skill intended for that request. The same skill covers someone saying "score these against the requirements," "compare these options," or "write the trade study." All five phrases appear as use cases in the description of trade-study-report, the skill that builds a scored comparison and a decision memo.